**Uplift, transform, reimagine and the delta catalog**

Uplift, transform and reimagine are the Code Modernization plugin's three words for kinds of move. Uplift means going to a newer version of the same technology. Transform means a rewrite in another technology. Reimagine means a rebuild on a new architecture. A related term, the delta catalog, is the list of things the newer version breaks that the code in question actually uses.